`SetAudioFile()` is a method of the `VirtualMic` class in the Zoom plugin's "Send Raw Audio" example for the Windows Video SDK, and it gives the virtual microphone a PCM file to play. Calling it is optional; the registration code leaves the line commented out. When it is used, it comes after the `VirtualMic` is created and before `setExternalAudioSource()`.

```cpp
VirtualMic* virtualMic = new VirtualMic();

// Optional: set audio file
// virtualMic->SetAudioFile("audio.pcm");

ZoomVideoSDKErrors err = audioHelper->setExternalAudioSource(virtualMic);
```